Priya, a marketing coordinator, finished bringing her data onto a new laptop, but the next morning her weekly report never ran and her favorite add-ons seemed dead. Nothing was lost. When Claude Desktop on third-party (3P) imports an export file, the zip file a user saves on the old device, its plugins, skills, and scheduled tasks all arrive turned off, even the ones that were on before. The last screen of the import names the ones that had been on, so Priya can use that list to decide what to switch back on.

Her old laptop still sits on her desk. Before she turns on the weekly report task on the new machine, she turns it off on the old one. If she doesn't, the task runs on both devices.